Writing a cleanup command for a real-estate listing writer, a developer builds one generic function: given an object type and an ID, either shelve it or remove it. She needs to know which combinations exist.

Claude Managed Agents (beta, `anthropic-beta: managed-agents-2026-04-01`) offers three of the four for agents (saved configurations) and the sessions created from them:

```http
POST /v1/agents/{agent_id}/archive
POST /v1/sessions/{session_id}/archive
DELETE /v1/sessions/{session_id}
```

Shelving follows one pattern for both types, a `POST` to the `/archive` subpath, named ArchiveAgent and ArchiveSession. Removal exists only for sessions, as DeleteSession. Agents have no delete endpoint, so her function should refuse that combination. It should also ask for confirmation before ArchiveAgent, which is permanent: the agent becomes read-only, existing sessions continue, new sessions cannot reference it, and it cannot be unarchived.